**One mock file per tool is tedious for a server with lots of tools. Shortcut?**

Add an optional `_server.md` to the `mocks/<server>/` directory of your Claude Code plugin eval suite. It is a single `type: agent` mock, meaning the judge model acts as the server, and it answers every tool named in its `tools:` frontmatter key:

```markdown
---
type: agent
tools: [list_issues, get_issue]
---
Act as an issue tracker holding three open bugs.
```

When a `<tool>.md` file exists for one of those tools, that file takes precedence over `_server.md`.

Be careful with `expect:`, the guard that validates a call's input. Placing it in `_server.md` is a load error unless `tools:` lists a single tool. Put the guard on the individual `<tool>.md`.